Cache diagnostics reached general availability for Go developers on 2026-09-28, when release 1.76.0 of the Anthropic Go SDK shipped. The feature was placed on the message creation parameters, `MessageCreateParams`, and on the message itself, `Message`. In both locations the name to look for is `diagnostics`.